Beyond per-user activity, the Claude Enterprise Analytics API supplies Claude Enterprise organizations with activity summaries and adoption breakdowns. An activity summary works at the organization level and holds daily, weekly, and monthly active users, seat counts, and pending invites. The adoption breakdowns show usage of classic projects, the new projects experience, skills, and connectors.